A checkout service asks the Claude API to pick a gift-wrap message, and it gives up if no answer arrives within its fixed time limit. The median call lands comfortably inside that limit, yet some orders still go out with the fallback text. The developer wonders why good typical numbers don't prevent this.

No person is watching here. For a machine caller with a deadline, the wait that usually matters is the whole call at a high percentile, measured against the deadline. The whole call counts because the service needs the complete answer. A high percentile counts because the slow requests are the ones that miss: p90 is the slowest 1 in 10 and p99 is the slowest 1 in 100. If the developer picks p99, it takes many tasks to measure reliably.